**Review comments: a gateway's model registry entry for Claude Opus 5**

An internal gateway keeps one JSON record per model. The keys are the team's own. This record was submitted for Claude Opus 5:

```json
{
  "id_claude_api": "claude-opus-5",
  "id_bedrock": "claude-opus-5",
  "id_bedrock_runtime": "anthropic.claude-opus-5",
  "batch_long_output_beta": "output-300k",
  "cache_write_usd_per_mtok": 6.25,
  "cache_read_usd_per_mtok": 0.50,
  "min_cacheable_tokens": 1024
}
```

1. **Both Bedrock IDs are wrong.** Amazon Bedrock expects `anthropic.claude-opus-5`, and Amazon Bedrock (bedrock-runtime) expects `global.anthropic.claude-opus-5`. The unprefixed `claude-opus-5` is right for the Claude API, Microsoft Foundry, Claude Platform on AWS, and Claude Models on Google Cloud in its Google managed and Anthropic managed forms.

2. **The beta header value is cut short.** It must read `output-300k-2026-03-24`. With it, the Message Batches API allows up to 300k output tokens, in beta. Synchronous Messages API calls stay at 128K. Consider sharing the value across records, since it also applies to Claude Opus 5.5, Opus 4.8, Opus 4.7, Opus 4.6, Sonnet 5.5, Sonnet 5, Sonnet 4.6 and Haiku 5.5.

3. **One cache write price is missing.** Prompt caching on Claude Opus 5 has two write prices per million tokens: $6.25 for the 5-minute cache and $10 for the 1-hour cache. Split the key in two. The $0.50 read price is correct for this model, but read rates differ by model, so do not copy it to other records.

4. **The caching threshold is too high.** The minimum cacheable prompt length on Claude Opus 5 is 512 tokens.

5. **Suggestion.** Hand-typed limits invite errors like these. The gateway could fetch limits and capabilities programmatically from the Models API.